**I've built a personal Claude Code skill that I like a lot. What's the way to get it into Cowork and my cloud work too?**

Enable the skill for your claude.ai account. That makes it available in Cowork sessions, Claude Code cloud sessions, and cloud threads in a project. Your account's skills are managed at [claude.ai/customize/skills/yours](https://claude.ai/customize/skills/yours).

This step is needed because a personal skill lives in `~/.claude/skills/` on your machine, and Cowork and cloud sessions don't read that folder. One exception applies: some sessions in a self-hosted environment don't load your account's skills, so enabling a skill on claude.ai doesn't guarantee that it appears in those sessions.